A Zoom Cobrowse backend may hold a placeholder or provisional PIN in a record made before the session starts, and user-facing flows should not depend on that value. This warning comes from the cobrowse-sdk skill of the Zoom plugin in Anthropic's knowledge-work-plugins repository. The PIN to hand to agents, the skill says, is in practice the one the customer SDK emits through an event, which is listened for with `session.on("pincode_updated", ...)`.